**Why shell start-up files can run before a Bash command is approved in Claude Code**

A person who refuses the first Bash command in a Claude Code session may find that their shell start-up files ran anyway. This behavior arrived in Claude Code 2.1.327, released November 17, 2026, which let those files run before approval so that a session's opening Bash command would be quicker. Anyone who does not want start-up files running at that point can disable the head start with this setting:

```
CLAUDE_CODE_DISABLE_SHELL_HEAD_START=1
```